**Q: Since users approve things on `auth.claude.com`, Anthropic is the identity provider in this setup, right?**

No. In Claude Platform OAuth (beta), the identity provider is never Anthropic. The term means a service in your own infrastructure with two jobs: it signs short-lived JWTs for your back end, and it publishes its public keys as a JSON Web Key Set (JWKS).

When your back end authenticates your OAuth app with one of those JWTs, called a client assertion, the token's `iss` claim is your identity provider's issuer. `auth.claude.com` then checks the assertion against the keys registered for that issuer and against your app's settings.